**The upload response shows my new version, so members are using it now, right?**

*I called Create Plugin Version in the Claude Plugins API for our Enterprise org and got the version object back. I took that as confirmation that it's live.*

Not necessarily. A version uploaded with `POST /v1/organizations/plugins/{plugin_id}/versions` becomes the one served to members unless the Plugin's served version has been pinned. When a pin is in place, your upload is stored without becoming the served version. The response can't settle the question, because it describes only the version that was stored. To find out what members actually get, read the Plugin back after uploading and check which version it serves.